`max_iterations` is an optional integer field of the `user.define_outcome` event in Claude Managed Agents (beta). It limits the iterate -> grade -> revise loop that an outcome runs against your rubric. The default is 3 and the maximum is 20. This Python event dict sets it to 5, with `RUBRIC_MD` as the Markdown criteria:

```python
{
    "type": "user.define_outcome",
    "description": "Build a DCF model for Costco in .xlsx",
    "rubric": {"type": "text", "content": RUBRIC_MD},
    "max_iterations": 5,
}
```